Daniel is building a math tutoring service on the Anthropic API and wants Claude to compute answers by running real code. He has begun sketching his own sandbox: a server that receives Claude's scripts, runs them and passes the output back.

He can drop that plan, because the code execution tool of the Anthropic API is a server-based tool that needs no implementation from the developer. Daniel includes the tool's predefined schema in his request, and Claude can then optionally execute Python code in an isolated Docker container. A student's request for pi to the 50th decimal place, for instance, can come back with code, its result and a text answer.

One limit shapes his design: the container has no network access, so code running there cannot make external API calls.